`workspace_id` is a writable profile key in `ant`, the Claude Platform CLI. A profile is the named record under which `ant` stores a sign-in. Writing this key updates the profile config and nothing else. A token issued before the edit is not rebound, so it remains scoped to the workspace for which it was minted. The new value reaches the credentials only when `ant auth login` runs again under the edited profile.

```bash
ant profile set workspace_id wrkspc_01... --profile other-ws
```